**Two CAs on one MCP tunnel: telling an Owner which to revoke**

During a replacement, a Claude Enterprise MCP tunnel holds both the outgoing and the incoming certificate authority (CA), so the Owner needs a value that singles out the outgoing one under **Certificates**. When the server certificate is one you supplied, work backward from the `tls.crt` now deployed: find the CA that signed it and fingerprint that CA's `ca.crt`. Save the result before you create the new CA. This is the step "Record the old CA's fingerprint".